**What does Anthropic keep from Claude Tag conversations? I assumed deleting a Slack message wipes it on their side too.**

It doesn't. For the conversations that Claude Tag (the Claude app for Slack channels) works in, Anthropic stores two kinds of data. One is a transcript per conversation, and it contains everything Claude read while doing the work. The other is the set of memory notes that Claude maintains for each channel. Removing a message in Slack has no effect on a transcript that already contains it, so once Claude has read a message as part of a conversation, the stored copy outlasts the Slack original.